Tomasz builds a Claude plugin for his newsroom. Besides skills, it includes an agent and a hook. Everything works when he tests in Claude Code, but an editor using ordinary chat on claude.ai reports that those parts never run, and she sees no warning or failure message.

This is expected behavior. A plugin's agents and hooks load in Cowork and Claude Code, while chat ignores them without raising an error. There is one exception: chat does not ignore them in a conversation with the unified Claude experience, which combines chat and Cowork.

Silence in chat therefore doesn't mean the plugin is broken. To confirm that the agent loads, Tomasz can upload the plugin to his own account and start a Cowork task. Anything the chat-only editors depend on belongs in skills or commands, which load in chat, Cowork, and Claude Code.